Rate limits on most internal systems were not set with multiple concurrent agent tool calls in mind, because those systems are built for humans, and Anthropic finds this capacity issue is often overlooked. Access is a separate hurdle. An agent in production has no tool to call until a system has API access, which the system's owner must expose, and in some organizations that takes months. Anthropic groups the two problems under "backend access and capacity" in "Don't let infrastructure slow down your agent build."